**Getting a machine-readable list of Claude Code sessions**

A script that needs to know which Claude Code sessions are running, or which background sessions are still working or blocked after losing their process, can get exactly that set as a JSON array. The command is `claude agents` with the `--json` flag, and it exits as soon as it has printed the list:

```bash
claude agents --json
```

Don't treat the result as complete when `~/.claude` is shared between multiple machines or containers, because a session that is running may not appear. The command belongs to agent view, which is in research preview.